**Why a downloaded chat image is a JPEG without metadata**

A chat image that downloads as a JPEG, possibly at a different size and with no location data or Content Credentials, is likely a copy and not the original file. The Claude Compliance API usually serves such copies for images that predate December 15, 2026 (UTC), and also whenever an image's original isn't available. Newer images with an available original download unchanged in their own format. This behavior belongs to the endpoint `GET /v1/compliance/apps/chats/files/{claude_file_id}/content`, called "Download file content".